**Q: How do I tell if my Claude connector URL is redirecting somewhere, and which URL am I supposed to register?**

Request the headers for the MCP URL you registered:

```bash
curl -sI https://your-server.example.com/your-mcp-path
```

Read the response status and the `Location` header. A `3xx` status that points at a different host means the target is the URL to register, because the connector should use the address your MCP server actually listens on. Otherwise Claude drops the `Authorization` header on the cross-host hop and the connection fails with "Authorization with the MCP server failed." The usual culprits are canonicalizing an apex domain to `www.`, geographic or region routing, and a vanity domain that forwards to a CDN.